**Q: Our LLM judge's scores on the k12-teacher-skills rubrics don't always match what we'd expect. How are we supposed to improve it?**

The evals README in the GitHub repository anthropics/k12-teacher-skills offers two ideas. One is optional: you may want to create individual LLM judges, with prompts that give more detailed instructions for each rubric criterion. The other is calibration over time, which the README calls an important aspect of using the criteria effectively. You calibrate by modifying the `What pass requires` field, the rubric column that states the specific, scoreable condition for a pass, or by tuning the prompts for your LLM judges. For that work, Learning Commons and Anthropic suggest a simple loop of partnering with education practitioners or researchers.